**`ClaudeSDKClient.get_context_usage()`**

`get_context_usage()` returns a `ContextUsageResponse` that breaks down context window usage by category, skill, and tool. This async method of the Python Agent SDK's `ClaudeSDKClient` includes the data that `/context` shows in an interactive session. To compute the breakdown, Claude Code makes several token-counting API requests, and those requests don't appear in the message stream.

```python
async def get_context_usage(self) -> ContextUsageResponse
```